**Decision guide: how channel-digest handles each Slack channel**

The channel-digest command belongs to the partner-built Slack plugin in the GitHub repository anthropics/knowledge-work-plugins, and it instructs Claude to treat every requested channel according to what it finds there. Three situations are covered.

*Can the channel name be found?* The lookup is done with the tool `slack_search_channels`, which Claude is told to use to obtain the channel's ID. If no channel matches the name, the command has Claude inform the user and carry on with the other channels in the request.

*Has the channel seen recent activity?* With an ID in hand, the next step is `slack_read_channel`, which reads recent messages. The command sets a limit of 50 messages for each channel so that the work stays manageable. When there turns out to be no recent activity, Claude is instructed to note that the channel has been quiet. It should also say when the last message was posted, but only if that information is visible.

*If the channel is active, what goes into its summary?* The command names four kinds of key activity: main topics, decisions, questions and notable messages. The summary for a single channel is capped at "3-5 bullet points maximum," and the selection rule is to focus on what is actionable or noteworthy. A busy channel whose 50 messages touch many subjects still has to be reduced to no more than that handful of points.